HIPAA-ready integrations are supported on the Claude API for organizations that handle protected health information (PHI). Once a Business Associate Agreement (BAA) is signed and the organization is HIPAA-enabled, supported API features can process PHI in a way that supports the organization's HIPAA compliance. The word "supported" limits the scope: on `api.anthropic.com`, HIPAA readiness applies only to the eligible features named in Anthropic's feature eligibility table, which lists the API features each data handling arrangement covers.